Sofia has used Claude Code on one repository for a long time, usually launching it from a subfolder. A command runs without asking, yet the personal settings file at the repository root, `.claude/settings.local.json`, contains no rule for it.

A second copy of the file is the thing to look for. Claude Code versions before v2.1.211 saved `.claude/settings.local.json` in the directory where it was started, and rules in that older file can still apply. Sofia should open the subfolder she launches from and check for a `.claude/settings.local.json` there.

If both files exist and set the same key, the root file's value applies for most single-value keys, `model` being one example. A different `model` left in the subfolder's file therefore loses to the one in the root file.